If you want Claude to pick up a set of instructions on its own whenever a request fits, such as a request to review a pull request, package them in a Claude Code plugin as a skill. Claude compares what the user asks with each skill's `description` frontmatter, then loads and follows the matching one. The instructions go in a file called `SKILL.md`, inside a dedicated directory beneath `skills/`. Direct use is possible as well, so typing `/my-plugin:review` starts the `review` skill of a plugin named `my-plugin`.